Whether Claude may display interactive charts and diagrams inside a conversation depends on the admin setting "Inline visualizations". The Compliance API's effective organization settings, which list what is currently enforced for an organization, report it as `inline_visualizations_enabled`. Members' ability to share plugins and skills with groups is found in the same list under `group_skill_sharing_enabled`.